**I assumed publishing a plugin takes three steps: create an empty plugin, upload a version, then mark it live. Is that how the API works?**

One request does all three. In the Plugins API for Claude Enterprise organizations, `POST /v1/organizations/plugins` creates the plugin together with its first version. That first version becomes the served version, meaning the version members are given, so no separate promotion call is needed for it.

The new plugin is owned by the organization, and the response body is the plugin object. On a fresh create you can see `served_version_id` and `latest_version_id` pointing at the same version. Your Enterprise Admin API key needs the `write:plugins` scope for this call.